An IT manager at a hotel group must decide where in Azure to host the models for a new code-scanning pipeline. He could reuse the place that already holds several other models, or click through the portal and accept its defaults.

Setting up the Claude Security plugin's GitHub Action on Microsoft Foundry begins with choosing a Foundry resource and project, and four points bear on that choice. The region must serve Claude; East US 2 is one that does. The job's role can call every model in the chosen resource, so reusing a shared one puts all its models within the job's reach. If nothing else uses the resource's API keys, he should turn them off with `disableLocalAuth`. Finally, he should check the resource's name and region, because the portal can pick its own. The name goes into the action's `foundry_resource` input.